**How to make a first bash tool request with the Anthropic Python SDK**

The bash tool lets Claude request shell commands that your own application runs. To enable it, add its definition to the `tools` list of `client.messages.create`. The current version is `bash_20250124`, which needs no beta header.

```python
client = anthropic.Anthropic()

response = client.messages.create(
    model="claude-opus-5-6",
    max_tokens=1024,
    tools=[{"type": "bash_20250124", "name": "bash"}],
    messages=[
        {"role": "user", "content": "List all Python files in the current directory."}
    ],
)

print(response)
```

The definition requires just two fields. `type` carries the version string, and `name` has to be exactly `bash`. You write no `input_schema`. The tool is schema-less, because the description of its inputs is built into Claude's model and can't be modified.

A call to the tool arrives as a response whose `stop_reason` is `"tool_use"`. Among its content blocks is a `tool_use` block, the structure that carries the request. For the prompt above, `claude-opus-5-6` can return this one:

```json
{
  "type": "tool_use",
  "id": "toolu_01A09q90qw90lq917835lq9",
  "name": "bash",
  "input": {
    "command": "ls *.py"
  }
}
```

At this point nothing has been executed. Read `input.command`, which here is `ls *.py`, and run it in the bash session your application maintains. Collect stdout and stderr together and send them back in a `tool_result` block. That exchange completes one round trip. Claude's next reply either asks for a further command in the same session or answers in text.